An engineer maintaining a customer support tool had built it on Claude through Amazon Bedrock. When a colleague mentioned that Anthropic had released another way to use Claude through Amazon Web Services (AWS), he wondered whether his existing setup was being withdrawn.

Anthropic's announcement of general availability for Claude Platform on AWS says directly: "Claude on Amazon Bedrock remains available." The two offerings exist side by side. Claude Platform on AWS lets AWS customers use the full Claude Platform with AWS authentication, billing, and commitment retirement, and it runs on infrastructure that Anthropic manages. On Bedrock, AWS is the data processor. The engineer's Bedrock route to Claude is still offered, and Claude Platform on AWS is a second option that he can evaluate.